**Q: My batch job reads flagged messages from the Safety Cases API and marks any 404 as permanently missing. Only a few fail per run. Is that logic safe?**

It gives up too early. When some message reads return 404 while others succeed, the error can be temporary.

A better sequence has three steps. Check the failing request against the limits on message reads. Then schedule another attempt for later. If the message still can't be read after that, stop relying on the read and investigate it another way, such as through its Transcript in the workspace's Case bucket (if there is one) or through your own logs.